**Non-overlapping 20,000-character pieces for Claude (Python)**

Take an extracted lease of 45,000 characters. Anthropic's Python example of meta-summarization (per-chunk summaries from Claude, combined at the end) divides it into three pieces: two of 20,000 characters and a remainder of 5,000. The pieces follow one another in order and share no characters. The unit is characters, not tokens, and the cut positions depend only on length. A one-line list comprehension does the slicing, inside a helper named `chunk_text`:

```python
def chunk_text(text, chunk_size=20000):
    return [text[i : i + chunk_size] for i in range(0, len(text), chunk_size)]
```